**Our gateway exposes Claude under an internal alias. How do I get the Effort control to show for it in Claude Desktop?**

Tell the app which Claude model is behind the alias. In Claude Desktop on third-party (3P), the `behavesAs` field of an `inferenceModels` entry names the Claude model behind an ID that Claude Desktop can't identify, such as a gateway routing alias. Write the entry as an object, with the alias in `name` and the Claude model in `behavesAs`. The picker then shows that model's **Effort** control.

The field also affects context size. When sessions reach the model through an LLM gateway, an unrecognized ID whose entry sets `behavesAs` and doesn't set `supports1m` (the field that adds a 1M picker entry) assumes the context window of the model that `behavesAs` names.